Subagents, the specialist agents that a supervisor agent delegates to in a hierarchical multi-agent system, can have subagents of their own. Anthropic's guide "Building Effective AI Agents" explains that such nested groups are abstracted from the supervisor. The supervisor interacts only with the subagent team leader and remains unaware of any further delegation that happens beneath that leader.